Attaching to a Claude Managed Agents session on Amazon Bedrock became possible from the command line on 2026-12-01, when version 2.15.0 of the Anthropic CLI (`ant`) brought Managed Agents support for Bedrock. Anyone who already knew `ant beta:sessions connect` had nothing new to learn, because the Bedrock counterpart shared its flags and its views. The beta command for this, which needed a Bedrock region to be set, was `ant beta:bedrock:sessions connect`.